Plus AI MCP, a Claude marketplace plugin, takes documents, notes and source material and turns them into slide decks from within Claude. The presentations it creates are native PowerPoint files in PPTX format. For output, the plugin offers two export types: editable PowerPoint files and PDF files.